The Salesloft integration for Claude lists 14 tools on its Claude marketplace page. In the order given there, they are:

- `account_by_id`
- `conversation_by_id`
- `conversation_recording_by_id`
- `conversation_transcript_by_id`
- `current_team`
- `current_user`
- `opportunity_by_id`
- `person_by_id`
- `search_accounts`
- `search_conversations`
- `search_opportunities`
- `search_people`
- `search_users`
- `user_by_id`

The integration gives access to live Salesloft data directly inside Claude.